**Q: New to this kit. I've merged a pair of subagents following the single-agent-loop-kit. How do I actually score the change?**

Anthropic's single-agent-loop-kit starts the measurement in its merge step with three actions. Run the eval as the next variant, a variant being one scored version of the system. Then write `change.md` in the variant directory: its first line says what changed in one sentence, and the rest says why. Finally, compare against the last variant that was kept:

```bash
python3 <skill folder>/scripts/compare.py .claude/hillclimb/<flow> <last kept variant> <this variant>
```

The reference point is the last kept variant, not simply the most recent run. Reading traces and testing any moved rules follow this comparison.